**Can I track down the one comment that won't load and deal with just that attestation?**

The Security posture page in claude.ai won't point you to it. It loads all of your organization's attestation comments together, so when a single stored comment cannot load, every member gets "This attestation may have a comment that couldn't be loaded." The page does not indicate which comment is responsible, and a reload might not end the message.

There may be no faulty comment at all, though. The same message appears when the page simply failed to load the comments for you. In that case a reload can end it, and another member might load the page without seeing it. Avoid clearing attestations to hunt for the culprit, since each clear permanently deletes any comment on that attestation.